**Q: A colleague sent me an `.mcpb` file and called it a "desktop extension." Is that a browser plugin for Claude?**

It isn't a browser plugin. A desktop extension is a local MCP (Model Context Protocol) server, packaged as an `.mcpb` file, that a member installs in Claude Desktop. "Local" means that it runs on the member's own computer, where it can use files and tools.

If you're on a Claude Team or Enterprise plan, your organization may limit what you can install. When its extension allowlist is on, you can't install any extension from an `.mcpb` file, and you can install only the listed extensions from the directory in Claude Desktop.